**Questions Go developers ask about Anthropic-defined tool structs**

*What does the date in a struct name mean?*

The Anthropic Go SDK names each Anthropic-defined tool with a version suffix followed by `Param`. `WebSearchTool20260318Param` is one example. The struct goes into a `ToolUnionParam` through the `Of*` field that matches it.

*Do I have to fill in `Name` and `Type`?*

For most of these tools you do not. Both fields are `constant.*` types, and their zero value marshals correctly, so an empty literal is a complete declaration:

```go
anthropic.ToolUnionParam{OfWebSearchTool20260318: &anthropic.WebSearchTool20260318Param{}}
```

*Is there a tool where `{}` is not enough?*

Yes, the two tool-search params. Their `Type` is a string enum, and you must set it:

```go
regex := anthropic.ToolSearchToolRegex20251119Param{
    Type: anthropic.ToolSearchToolRegex20251119TypeToolSearchToolRegex20251119,
}
bm25 := anthropic.ToolSearchToolBm25_20251119Param{
    Type: anthropic.ToolSearchToolBm25_20251119TypeToolSearchToolBm25_20251119,
}
```

The BM25 names carry an underscore between `Bm25` and the date, and the regex names have none.

*Which struct declares the memory tool?*

The memory tool is `MemoryTool20250818Param`. It follows the usual naming pattern, and it is not one of the tool-search exceptions.

*Why does the advisor tool's name start with `Beta`?*

The advisor tool lives in the beta namespace. Its struct is `BetaAdvisorTool20260301Param`, and a request that uses it is sent with `client.Beta.Messages.New`.